# Questions and answers: Claude Code hooks that run differently than expected

**My `SessionStart` hook has `"if": "Bash(git *)"` and never runs. Why?**
The `if` field, a permission-rule filter on a hook handler, is evaluated only on `PreToolUse`, `PostToolUse`, `PostToolUseFailure`, `PermissionRequest`, `PermissionDenied` and `PreSkillShellCommand`. A hook on any other event doesn't run when `if` is set, so remove the field.

**Why does `"Edit(src/**)"` skip edits in `packages/app/src`?**
For a file tool, a `dir/**` pattern is tied to the working directory. It covers the `src` directory there and everything under it. `"Edit(**/src/**)"` matches a directory named `src` at any depth.

**The command began with `npm test`, yet my `Bash(git *)` hook ran. Is that correct?**
It is, if the full command was `npm test && git push`, because Claude Code checks each subcommand. It also strips leading `VAR=value` assignments, so `FOO=bar git push` matches the same pattern.

**Does command substitution hide a command from the pattern?**
Commands inside `$()` and backticks are checked. `Bash(rm *)` runs its hook for `echo $(rm -rf /)` and not for `echo $(date)`.

**How does Claude learn that my background command hook failed?**
`async: true` runs the hook in the background without blocking. To have Claude woken, set `asyncRewake: true` and exit with code 2. Claude receives the hook's stderr as a system reminder, with stdout used when stderr is empty.

**Do those two fields work on `Interrupt`?**
Claude Code ignores both `async` and `asyncRewake` on that event.